Haiku models are the exception in Claude Enterprise model access settings, the controls in Organization settings > Models that determine which Claude models members may use. They cannot be disabled, and they are always available to every member of the organization. The purpose is a guarantee: however many other models an organization switches off, or however few a custom role grants, each member still has at least one model to fall back to.